An invoice-coding tool never searches the web, so its maintainer wants the eval report's columns reduced to cost and latency, plus a nicer name for the accuracy grade. She has started copying the report's loading code to build her own version.

No custom adapter is needed. In Claude's hillclimb eval report, the adapter is the part that reads a run directory and produces the hillclimb/v2 `state.json`. The built-in one passes `perf_fields` (runtime columns) and `metrics` (graded qualities) straight through from `.claude/hillclimb/<flow>/_state.json` when they are present there. Writing that file is the way to override the columns. For a flow named `invoices`, the path is `.claude/hillclimb/invoices/_state.json`:

```json
{
  "metrics": [
    { "id": "account_ok", "label": "Right account", "kind": "binary" }
  ],
  "perf_fields": [
    { "id": "cost_usd" },
    { "id": "latency_s" }
  ]
}
```